Ordinary attribute access works for a response property even when that property is undocumented. If you know its name, the Anthropic Python SDK lets you read it straight from the Pydantic response model, where it is kept as an extra field. If you want every such property at once, ask for the dict in `response.model_extra`. In this snippet, `response` is an object returned by the SDK and `unknown_prop` is a placeholder for the real property name:

```python
one_value = response.unknown_prop
all_extras = response.model_extra
```